# Decision guide: Claude Code stops at startup on a Claude for Government device

When Claude Code (early access in Claude for Government) fails at launch or just after sign-in, the exact message tells you where to look.

**Check the settings location** if a first start shows `Unable to connect to Anthropic services` before any sign-in screen. The keys `forceLoginMethod` and `forceLoginGatewayUrl` were not read from a system-level location, meaning a system file, macOS configuration profile, or machine-level Windows policy. Verify the placement for that operating system and start Claude Code again.

**Check the user's old credentials** if Claude Code exits before sign-in with `Administrator policy requires a Cloud gateway sign-in on this machine`. Look for `ANTHROPIC_API_KEY` or `ANTHROPIC_AUTH_TOKEN` in the environment, an `apiKeyHelper` in user settings, or a saved Claude Console key. Delete the variable or helper entry, or have the user run `claude auth logout` in a terminal. They then start `claude` and sign in.

**Check the Config page** for `Cloud gateway <address> refused managed settings for this account (403): Claude Code may not be enabled for your organization`. The **Claude Code** switch is off for the user's tenant, organization, or directory group, and **Compare config across levels** identifies which. Enable it under Product availability at that level, or at the tenant level use **Reset to default** so each organization's switch governs. The user then relaunches.

**Read the rest of the message** for `Couldn't load settings from Cloud gateway <address>`, since it states whether the gateway was unreachable or its settings could not be applied. If told to check the network connection, confirm HTTPS access to the gateway on port 443 and relaunch. Take any other wording, or a repeat failure, to your Anthropic representative.